**Q: Our agents keep typing in the code and getting 30308 with "Cobrowse code not found" on the Zoom agent desk. What do we do about it?**

Error `30308` on the Zoom-hosted CoBrowse agent desk means that the pincode is not found. The troubleshooting guide in the cobrowse-sdk skill of the Zoom plugin for Claude gives these fixes among its advice:

- Ensure that the customer session is active and not expired before the agent joins.
- Use the latest PIN emitted by the SDK's `pincode_updated` event.
- Have the agent re-enter a fresh PIN from a newly started customer session.

If your app restarts or uses in-memory state, the guide also says to persist the session/PIN mapping or to avoid strict local PIN gating for desk launch.